Home cooks and professional brewers both use a fermentation-advice app. Hobbyists want a fast, inexpensive reply, while breweries pay for careful troubleshooting. The developer is sketching a router that sends each group to a different Claude model.

A second model isn't needed for this trade-off. The effort parameter on Claude Platform tells one Claude model how many tokens to spend on a response. A higher level spends more tokens and buys more capability. A lower level gives up some capability and returns faster, cheaper output.

In the Messages API, the app can keep a single model ID, such as `claude-opus-5-6`, and change only `output_config.effort` from request to request: a lower level for the hobby tier and a higher one for the brewery tier.